**For my writeup I picked our ugliest transcript as the benchmark for each preserved-thinking patch. Reasonable?**

Use it as an illustration if you like, but make decisions on the slice: the full set of conversations you replay against the Claude API to measure invalidated thinking blocks on a model such as Claude Sonnet 5.5. A swing in one conversation is never grounds for keeping a fix or for reverting it, whichever direction it goes.

Check each patch with `prefix_diff.py`, which prints one line per history edit on the request pair where a conversation first broke. Once those lines are all cleared, replay the same slice and compare the share of conversations with a break and the first-break turn against the previous kept state.